**My Claude Messages API calls with the web fetch tool started returning 400, and I changed nothing. Our Managed Agents sessions still run. What happened?**

Ask whether an organization admin turned web fetch off. Since October 20, 2026, admins have been able to do that on the **Capabilities** page of the Claude Console, and your symptoms match.

With web fetch off, a Messages API request that includes the web fetch tool fails with a 400 error. A Claude Managed Agents session handles it differently: each `web_fetch` call returns an error result to the agent instead, which explains why those sessions don't show the same 400.

If the admin only meant to limit certain sites, the same page offers another route. With web fetch on, admins can set allowed or blocked domains for it there.